The foreword of Anthropic's guide "Claude for the legal industry" argues that the legal profession is at an inflection point. It names three pressures that make the work more demanding: matters are more complex, clients expect faster turnaround, and hiring is harder than it used to be. The foreword says AI has meanwhile matured from a curiosity into a practical tool that can help with all three. Anthropic's view is that firms and legal departments that adopt AI thoughtfully now will be better positioned for what comes next.